**Every new hire has to add our team's plugin marketplace to Claude Code by hand. Can the repo just do that for them?**

Yes. Claude Code has a setting called `extraKnownMarketplaces` that registers additional plugin marketplaces by name. Put it in the repository's `.claude/settings.json`, and people who open the repository get the marketplace without adding it themselves, once they accept the workspace trust dialog for that folder. To cover the whole organization instead, put the key in managed settings, and everyone those settings reach gets the marketplace.

Claude Code registers each listed marketplace that it doesn't already know. Registration covers the marketplace itself. Plugins are turned on through the separate `enabledPlugins` key, and whether one installs depends on the plugin's source and on which file enables it.